The Models API lets code query the limits and capabilities of Claude Haiku 5.5 programmatically. An application that uses `claude-haiku-5-5` can call it to look up this information instead of depending on values that a developer copied by hand. It is the Claude Platform interface that Anthropic points to for retrieving these model details from a program.